A question like which subscriber opened a given campaign, or what a subscriber's name or email address is, involves personal information about an individual. That category of information is not visible to the connector that links Claude with Campaign Monitor, the platform for creating, sending and measuring marketing campaigns. Its Claude marketplace listing states this among the connector's limits.